A client can check a tool's structured result against a declared shape when the tool publishes one. In version 2026-07-28 of the Model Context Protocol (MCP), publishing is optional, but it creates obligations of different strength: conformance is a MUST for the server's `structuredContent` value, and validation is a SHOULD for the client. The shape is a JSON Schema placed in the tool definition's `outputSchema` property.

```json
"outputSchema": {
  "type": "object",
  "properties": {
    "humidity": { "type": "number", "description": "Humidity percentage" }
  },
  "required": ["humidity"]
}
```